**400 error after upgrading to Claude Sonnet 5.5 with `tool_choice`**

*Swapped Claude Sonnet 5 for `claude-sonnet-5-5`. Requests that force a tool call now fail with a 400. Bug?*

That's expected behavior. Claude Sonnet 5.5 returns a 400 error for forced tool use, which means a `tool_choice` of type `any` or type `tool`. Changing from one of those types to the other won't help, since both are rejected. It's among the five known ways that code written for Claude Sonnet 5 can break on Claude Sonnet 5.5. Search your codebase for requests that set either type and remove the forcing before you send them to this model.